`.changelog/` is the directory beside `CHANGELOG.md` that holds changelog entries, per the anthropic-sdk-typescript `CLAUDE.md`. If `.version-manifest.json` exists, every PR adds an entry or carries the `skip-changelog` label, and CI fails it otherwise. An entry is a new file under any name, such as `close-socket.md`, whose first line is a Conventional Commits subject:

```
fix(client): close the socket on timeout
```

A blank line and a Markdown body may follow. A footer in the body has no effect, so only a `!` marks an entry as breaking. Release automation moves entries into `CHANGELOG.md`, which isn't edited by hand.